**Identifying a bash code execution output file in the Claude Messages API**

In the Claude Messages API, a bash code execution output block points to a file through a string field called `file_id`, next to a `type` of `"bash_code_execution_output"`. With a placeholder standing in for the ID, the shape is:

```json
{ "type": "bash_code_execution_output", "file_id": "..." }
```

Two types share these fields. One is `BashCodeExecutionOutputBlock`, and the other is the version used in requests, `BashCodeExecutionOutputBlockParam`.